Start date, end date, monthly rent, and security deposit are grouped as one item when Claude is asked to summarize a sublease, while the sublessor, the sublessee, and the original lessor make up another. In Python the two items are these strings:

```python
"Term and rent (start date, end date, monthly rent, and security deposit)"
"Parties involved (sublessor, sublessee, and original lessor)"
```

Both belong to `details_to_extract`, a six-item example list of the points that a sublease summary might capture.